The Harvest plugin for Claude acts as the signed-in person. It only sees or changes what that person's Harvest role and permissions allow. Two consequences are spelled out in its marketplace listing: a member cannot read another member's time, and a member cannot read a money figure that their role hides. The limit applies both to viewing records and to changing them.